**Which label do I exclude from our cluster-wide DNS rule?**

*Our platform team keeps a NetworkPolicy granting every pod cluster DNS. We're adding self-hosted Claude Managed Agents in `gateway` mode. What should I ask them to change?*

Ask them to exclude pods labeled `anthropic.com/role: sandbox` from that policy and from any similar one. A rule that gives all pods cluster DNS also lets sandbox code send data out inside DNS lookups. The exclusion applies in `gateway` mode, where sandboxes reach listed hosts through the egress gateway, and in `closed` mode, which blocks internet access.

Don't count on the sandbox's startup checks to catch a mistake, because they can miss this access. Run the DNS checks from the documentation in your release's archive when you install on Kubernetes, and again whenever your policies change.